**When a connector can be submitted to the Connectors Directory**

An author doesn't have to wait for a submission window to send a remote MCP server or MCP App to Claude's Connectors Directory. New submissions are accepted at any time, because the developer portal, found at claude.ai/directory/manage, is always open. The account needs a paid Claude plan, and any paid plan qualifies. What does vary is the turnaround for submissions that a person reviews, since it follows the volume of the queue.